A clinic data manager has two fields to police. One should always follow a fixed text format, and the other should hold only one of a few permitted words. He wants odd entries marked for review.

Anthropic's clinical-note-extract skill, in the anthropics/healthcare repository's healthcare plugin, offers a check for each. A check is written in a field's schema entry as `{kind, ...params}` and is applied by the orchestrator's validation pass after extraction. The `pattern` kind takes a `regex` parameter and flags a `value` that doesn't match it, which suits the formatted field. The `enum` kind takes a `values` parameter and flags a `value` not in the list, which suits the field with permitted words.

One caution applies to `enum`. The extraction worker reads the whole schema, so candidate answers should not go in `values` if the worker shouldn't see them.